**I pass a token through environment variables rather than a named profile. How do I tell which resources Terraform can manage with it?**

Trace where the token originated. On the Claude API, the Anthropic Terraform provider's resources accept different credential types, including federation profiles, logins, workspace-scoped Developer API keys and Admin API keys. A token maps onto those types in two ways:

- One obtained from the federation environment variables is treated as a federation profile.
- One supplied in `ANTHROPIC_AUTH_TOKEN`, or in the provider block's `auth_token` argument, is treated as the credential it came from.

For example, a token from a login made with `--scope org:admin` still counts as that login when you put it in `ANTHROPIC_AUTH_TOKEN`. It suits organization resources such as service accounts, but lacks the default scopes that Claude Managed Agents resources need.